The Messages API `thinking` object sets whether Claude thinks in thinking blocks, with a `type` such as `"adaptive"`, under which Claude determines whether and how much to think:

```json
"thinking": {"type": "adaptive"}
```

This setting doesn't transfer unchanged to two other Claude surfaces. Through OpenAI SDK compatibility, `"adaptive"` returns a 400 error. In Claude Managed Agents, an agent lacks a `thinking` field, because Managed Agents applies adaptive thinking itself, or extended thinking with a fixed, unchangeable token budget on Claude 4.5 models.